**Hold (term in Claude async tools)**

To hold a `wait` call is to give it no answer until a running call finishes or the time limit passes. An async tool loop on the Claude Messages API does this only when the response contains nothing but `wait` calls and a call is running. A lone `wait` with no running call is answered right away. When the hold ends, the answer to the `wait` call and the late results, the final results of background calls, travel in one message. Anthropic's Python tutorial checks for a wait-only response like this:

```python
if all(call.name == "wait" for call in calls):
    limit = MAX_WAIT_SECONDS
```